Who issued the token, which workload it names, whom it is meant for and how long it lasts: these are the points to verify on an Idira Secure Workload Access JWT-SVID used for Workload Identity Federation with the Claude API. The registered issuer URL belongs in `iss`, and the SPIFFE ID matched by the rule belongs in `sub`. The value `https://api.anthropic.com` must be in `aud`; if it is missing, ask for a token with that audience. At most `3600` seconds is allowed for `exp - iat`, unless the issuer's maximum was raised.